A finance-minded administrator sees that an agent session on Amazon Bedrock has already spent more than she likes. She tries to tighten its limit to a figure below what it has used, and gets a 400 error.

In Claude Managed Agents on Amazon Bedrock (beta), Update Session (`POST /anthropic/v1/sessions/{session_id}`) applies two checks to a `budget` object, which defines the session's enforced spend ceiling. The request fails with a 400 error if `max_list_cost` is at or below the list cost the session has consumed. It also fails if the session has used a model that has no list price. She therefore needs a `max_list_cost` strictly above the consumed amount; budget amounts are in cents, so "500" is $5.

Sending `"budget": null` skips both checks, but it removes the ceiling, which cannot be re-added. On a session with no budget, `null` changes nothing.